`error.details.error_code` is the place in the response body where Add Project Tag Value, a Claude Admin API endpoint in beta for eligible Claude Enterprise organizations, reports its specific errors. Five codes come with HTTP 400: `cmek_key_disabled`, `invalid_tag_value`, `tag_key_archived`, `tag_key_not_list` and `too_many_listed_tag_values`. One code, `sandbox_egress_restricted`, comes with HTTP 403. The general HTTP errors can be returned by this endpoint as well.